Organization webhooks requests, made through the Admin API on the Claude API (beta), return a `409` if another request changed your organization's endpoints at the same time. The fix for this case is to retry the request. It differs from the other cause of a `409`, a request that would make two enabled endpoints share a URL, so check for a URL clash when the status appears.